At a blood donation scheduling nonprofit, the organization admin can see the health-data option in the Claude Console, but its button is grayed out. She isn't sure which Anthropic team to write to.

She is trying to enable HIPAA readiness, the Claude API arrangement for protected health information (PHI), and the right contact depends on the state of the **HIPAA compliance** card:

- A disabled **Enable** button, her case, goes to Anthropic support (`https://support.claude.com`) or the account team.
- A card hidden because the company confirmed that the organization doesn't process PHI means PHI workloads need a separate organization.
- A card missing for any other reason goes to the Anthropic sales team (`https://claude.com/contact-sales`). Anthropic then executes the Business Associate Agreement (BAA) and enables HIPAA readiness for the organization.

Enablement is permanent, so an administrator can't reverse it afterward.